**Recruiter BFF: An Overview**

Recruiter BFF, abbreviated RBFF, is a job search plugin listed in the Claude marketplace on claude.com. It is made for job seekers and costs nothing to use. Its listing states that everything is kept in plain files that the user owns.

The feature that the listing describes first is a match check that happens before an application goes out. A job seeker pastes a job posting, and, according to the listing, RBFF returns three things: a score from 1 to 5, a check of the posting's key requirements against the person's resume, and a straight answer on whether to apply or skip.

Other stages of a search are covered as well. The listing says that once a user lands an interview, the plugin builds an interview guide from that user's own background, and that a story bank keeps their best answers. It also says that RBFF finds fresh roles, tracks applications, and helps with the user's resume and LinkedIn.

These abilities are packaged as eight skills, each a named component that handles one kind of request:

1. application-tracker
2. contacts
3. evaluate-role
4. find-jobs
5. interview-guide-engine
6. job-search-automation
7. job-search-setup
8. your-materials